`mticker.FuncFormatter` is how the data-visualization skill in Anthropic's Data Analyst plugin connects its `format_number` helper to a matplotlib axis. That helper abbreviates numbers with B, M or K, and its `'currency'` type adds a `$` prefix. The skill wraps it in a lambda and passes the result to `set_major_formatter` on the y-axis, so the axis's major tick labels appear as abbreviated dollar amounts.

```python
import matplotlib.ticker as mticker

ax.yaxis.set_major_formatter(mticker.FuncFormatter(lambda x, p: format_number(x, 'currency')))
```